**How much goes in, how much comes out, and how long it takes**

Three quantities shape a large request to Claude Fable 5.2: its context window, its maximum output, and its latency.

The context window is 1M tokens. A token count only becomes meaningful in words once the tokenizer is known, because the tokenizer determines how text is divided. On the current tokenizer, introduced with Claude Opus 4.7, 1M tokens is roughly 555k words or 2.5M Unicode characters. Models before Claude Opus 4.7 fit about 750k words in the same 1M tokens. Another published approximation puts 200k tokens at roughly 150k words. That ratio matches the older 750k figure, so the 555k estimate is the one to use when sizing text for Claude Fable 5.2.

Output has a much smaller ceiling. On the synchronous Messages API, Claude Fable 5.2 produces at most 128K tokens. Some models can go further on the Message Batches API, where the beta header `output-300k-2026-03-24` permits up to 300k output tokens. The supported models are Claude Haiku 5.5; Claude Sonnet 5.5, 5, and 4.6; and Claude Opus 5.5, 5, 4.8, 4.7, and 4.6. The list omits Claude Fable 5.2, Claude Opus 5.6, and Claude Sonnet 5.6.

Both sizes feed into waiting time, since actual latency depends on prompt length, output length, and thinking effort. The published ratings only rank models relative to the current lineup. Claude Fable 5.2 and Claude Opus 5.6 are rated Moderate. Claude Sonnet 5.6, at $2 input and $10 output per million tokens, is rated Fast. Claude Haiku 5.5, priced from $0.10 / $0.50, is rated Fastest.